Beta constants and beta message types are not stored side by side in Anthropic's C# SDK. A developer calling Claude's beta Messages endpoint finds the message type, `BetaMessage`, and the MCP server URL definition type, `BetaRequestMcpServerUrlDefinition`, in `Anthropic.Models.Beta.Messages`. For the constants that are shared across the SDK's beta features, the developer drops the last segment of that name and arrives at the parent namespace, `Anthropic.Models.Beta`.

```csharp
// types for client.Beta.Messages.*
using Anthropic.Models.Beta.Messages;
// one level up: shared constants
using Anthropic.Models.Beta;
```